`AudioCapture` is the C++ class in the Zoom plugin's Raw Audio Capture example that writes Zoom Video SDK audio to disk on Windows. Its constructor opens the output `std::ofstream` with `std::ios::binary`. The `OnMixedAudio` method returns at once if the data pointer is null, then takes a `std::lock_guard<std::mutex>`. It writes the PCM buffer only when the file is open, the buffer is non-null and the length is greater than 0. The relevant lines are:

```cpp
m_outputFile.open(outputPath, std::ios::binary);
```

```cpp
if (!data) return;

std::lock_guard<std::mutex> lock(m_mutex);
```

```cpp
if (m_outputFile.is_open() && buffer && length > 0) {
    m_outputFile.write(buffer, length);
}
```